`context` is the optional parameter of a `completion/complete` request, the client's request to a server for completion options, in the Model Context Protocol (MCP) schema version 2026-07-28. It supplies additional context for completions. Its `arguments` field, also optional, maps string keys to string values and holds previously resolved variables in a URI template or prompt.

```ts
context?: { arguments?: { [key: string]: string } };
```